Open `.env` first when a Docker Compose install of self-hosted Claude Managed Agents must trust the private authority behind a Model Context Protocol (MCP) host. An existing `SSL_CERT_FILE` value means you only add the certificate to that file. Without one, the certificate gets mounted:

1. Place `ca.pem` beside `docker-compose.yml`, then run `chmod go+r ca.pem`.
2. Uncomment the `/etc/cma-server/ca.pem` mount, repeating it under `cma-server` if that service lists its own `volumes:`.
3. Write `SSL_CERT_FILE=/etc/cma-server/ca.pem` into `.env`.
4. Recreate the `cma-server` container.